**Approving every single desktop action is driving me nuts. How do I get asked only when Claude uses the keyboard, and maybe clicks later?**

Filter on the tool name inside `confirm`, the approval callable of the beta computer toolset in Anthropic's Python SDK. Here `ask_user` is your own prompt function:

```python
from anthropic.tools.computer import BetaComputerConfirmContext

ASK_FIRST = {"type", "key", "hold_key"}

def confirm(context: BetaComputerConfirmContext) -> bool:
    if context.member not in ASK_FIRST:
        return True
    return ask_user(f'Allow the "{context.member}" tool?')
```

Unlisted tools pass automatically, while keyboard tools wait for a person. To cover clicks as well, extend the set with `left_click`, `right_click`, `middle_click`, `double_click`, `triple_click`, `left_click_drag`, `left_mouse_down`, and `left_mouse_up`. The TypeScript SDK supports the same pattern with `ctx.member`.